**Quickest fix when Claude Code says it could not load AWS or Google Cloud credentials?**

Sign in again with your provider's own command, then retry. Use the line that matches your cloud:

```bash
aws sso login --profile myprofile
gcloud auth application-default login
```

Before doing that, read the detail after the `·` in the `Could not load AWS credentials` or `Could not load Google Cloud credentials` message. If it says `AWS default-chain credential resolve timed out`, the AWS credential chain hung instead of failing, and you should follow the timeout troubleshooting. That begins with running `aws sts get-caller-identity` in the same shell, under the same `AWS_PROFILE`, to see whether it hangs too.